`egress.mode: gateway` adds a step for Kubernetes deployments of self-hosted Claude Managed Agents that upgrade from release 0.15.0 or earlier: name your server's Services in the sandbox values file, or `helm upgrade` fails. Docker Compose deployments coming from those releases have a different task. If you have your own Compose files or mounted files, update the earlier Compose paths, or the new stack doesn't find your files.